# Four mistaken assumptions about Claude cost controls

**"A session budget only counts tokens."** On Claude Managed Agents, a session budget caps one session's list cost, and the platform meters web searches and session running time along with tokens. The platform enforces the cap as a hard stop, on any model with a list price. The amount is written in cents ("500" is $5), and a deployment applies one and the same budget to each session it starts.

**"Hitting the budget kills the session."** The session pauses with `stop_reason: budget_reached` once spend is at the cap or a fraction over it. Increasing the budget lets the session continue.

**"The output cap can be sized to a normal turn."** `max_tokens` caps the length of one response. In agentic work nearly every turn finishes well under 16,384 tokens, yet a single longer turn terminates the whole attempt. On Anthropic's internal repository tasks, Claude Fable 5.2 exceeded 16,384 tokens in 1.7% of turns when given a higher cap, while a cap of 16,384 ended 85% of its attempts. A higher cap buys room for that uncommon long turn.

**"Re-running failures at higher effort is an accuracy technique."** Effort sets how much the model thinks, calls tools, and verifies its work. Running checkable tasks at low effort and repeating only the failures at `high` did score slightly above running everything at `high` for Claude Opus 5.5 on a SWE-bench Pro subset. Most of that small gain belongs to the second attempt itself: taking the failures of one `high` run and repeating them at `high` scores about the same, at greater cost. Adopt the policy for its lower bill.